A fitness studio's developer, Amara, is adding Zoom sign-in to a phone app. A colleague asks where she plans to hide the app's secret, and she realizes she has no good place.

The `zoom-oauth` skill in the partner-built Zoom plugin (Anthropic's knowledge-work-plugins repository) classifies mobile apps and single-page apps (SPAs) as public clients, which it defines as clients that can't keep secrets. Backend servers, which can, are confidential clients. According to the skill, public clients require PKCE, Proof Key for Code Exchange (RFC 7636), pronounced "pixy". These apps also use the OAuth `state` parameter for CSRF protection.

The skill gives Amara three documents in order. `concepts/pkce.md` explains why PKCE is required, `examples/pkce-implementation.md` supplies a complete code example, and `concepts/state-parameter.md` covers CSRF protection.